**Building a permission list from routes alone misses four actions**

An engineer who derives an IAM policy for Claude Platform on AWS purely from API paths will overlook permissions that no public route stands behind. Authenticating with a bearer token depends on `CallWithBearerToken`. Opening the Claude Console depends on `AssumeConsole`. Seeing the control for requesting higher rate limits depends on `ListAccountRateLimitIncreaseRequests`, and submitting that request depends on `CreateAccountRateLimitIncreaseRequest`. Searching the route-to-action mapping tables for the two rate limit actions finds nothing, since those tables cover only public API routes.